**Recovering from a thinking-related 400 without `drop_block`**

An app on a cloud platform may receive a 400 because edited history no longer matches a replayed thinking block. This comes from the preserved-thinking check on Claude models such as Claude Mythos 5.2. If that platform does not provide the check's controls, the app cannot opt a request into `drop_block` to test what would be lost. Recovery then happens in the app: it removes thinking, sends the request again, keeps a record of the removal and persists it. The name of this procedure is strip-and-retry.